**Claude has no way to register an OAuth client**

OAuth discovery for a Claude connector fails when the authorization server behind the MCP server leaves Claude unable to obtain a client identity. The developer fixes this by offering any single one of three options. Supplying credentials set up ahead of time is the pre-registered client route. Publishing `"client_id_metadata_document_supported": true` signals Client ID Metadata Documents, or CIMD. Listing a `registration_endpoint` in the authorization server metadata signals RFC 7591 dynamic client registration, or DCR.